**Incident review (hypothetical): the supplier payment that went to the wrong payee**

*System.* An accounts agent built on the Claude API used async tools, meaning tools whose results can show up much later in the conversation than their calls. It read support tickets with one tool and paid suppliers with another, which accepted a payee as free text.

*What happened.* An outsider filed a ticket worded like an approval notice, with a new payee included. The ticket tool returned that text while the real approval call was still running. Claude called the payment tool with the payee from the ticket, and the application paid without checking anything.

*Classification.* This was indirect prompt injection: an attacker who could influence text in tool output planted instructions to redirect Claude. Tickets are one route. Emails, build logs and fetched pages are others, and a tool doesn't need to be async to carry the attack.

*Missing controls.* An application protecting a risky step has two jobs, and this one did neither.

1. It should have refused the payment until its own records showed a passed approval.
2. It should have taken the step's values from those records, not from Claude's call.

*Fix.* The payment tool now takes an ID, and code resolves that ID to a payee. The other acceptable design checks the value against a list that the application keeps. Addresses and URLs get the same treatment.

*Remaining risk.* Injected output can't get past these checks. It can still change which approved payment or which listed payee Claude uses, and when. Treating all tool output as untrusted lowers that risk but doesn't remove it.